**Preventing Claude Code from registering the official plugin marketplace**

An administrator who wants Claude Code to skip its first registration of `claude-plugins-official` can't rely on `CLAUDE_CODE_DISABLE_NONESSENTIAL_TRAFFIC=1`, because the registration goes ahead with that variable set. Managed settings offer working controls, and any one of them is enough. Omitting the marketplace from a `strictKnownMarketplaces` allowlist blocks it, and so does naming it in `blockedMarketplaces`. The environment-variable route is to put the value `"1"` in the managed `env` block for `CLAUDE_CODE_DISABLE_OFFICIAL_MARKETPLACE_AUTOINSTALL`.